**Two Claude models with equal capabilities and different gates**

Verification status, rather than capability, separates two of Anthropic's models. One of them is Claude Fable 5.2. The other delivers what Claude Fable 5.2 delivers, yet it goes only to organizations that have passed Anthropic's Cyber Verification Program or its Life Sciences Verification Program. That restricted model is Claude Mythos 5.2. A team planning to call it needs verification through one of those programs first, and it should not expect a more capable model than Claude Fable 5.2 once it has access.